**Earlier classifier answers after a push in Claude Approvals**

The `reuse` key says what continues to count after a push. When a push changes the diff, an earlier classifier answer can count in the cases listed under `reuse`. It can also count where the push changes only covered files whose rules don't name the classifier. One kind of run is more sensitive: after a run that read the commit messages, any push can start another run. Claude Approvals is in public beta on Team and Enterprise plans.